"Access business data from hundreds of sources" is the tagline attached to one of the plugins in the Claude marketplace. Someone looking for a way to reach business data from many sources inside Claude would find it under the name Coupler.io, which the marketplace lists as a plugin that can be added to Claude.